Site supervisors feed daily notes, delivery slips and inspection results into one construction-diary agent for months. The developer suspects that the conversation eventually outgrows what the model can hold. He estimates when that happens by counting characters, and he wants a real signal for his monitoring page.

Claude Managed Agents emits one. The `agent.thread_context_compacted` event is sent when the conversation history was summarized to fit context. It includes `pre_compaction_tokens`, which shows how much was squeezed.

The developer can watch for that event type on the session stream, `GET /v1/sessions/{id}/events/stream`, or find it in the events list at `GET /v1/sessions/{id}/events`. Recording the event's `processed_at` timestamp together with `pre_compaction_tokens` gives the monitoring page a dated marker for each summary. When a supervisor reports an odd answer about an early concrete pour, the marker shows whether the history had been summarized by then.